**Q: Since I can create RBAC groups from the Anthropic Rust SDK, I can create RBAC roles the same way, right?**

No. The beta resource `client.beta().organization().rbac_roles()` in the Anthropic Rust SDK only reads RBAC (role-based access control) roles. It has no create, update or delete method, unlike `rbac_groups()`, which has all three.

Two methods are available. `list(RbacRoleListParams)` calls `GET /v1/organizations/rbac_roles` and returns `Page<BetaRbacRole>` when awaited. `retrieve(RbacRoleRetrieveParams)` calls `GET /v1/organizations/rbac_roles/{rbac_role_id}` and returns one `BetaRbacRole`.

```rust
// params: RbacRoleListParams
// awaiting returns Page<BetaRbacRole>
client.beta().organization().rbac_roles().list(params).await
```